`/claude-api prompt-audit` reviews the wording of a prompt sent to the Claude API. Its reference material consists of pattern tables and a keep list, which are used to identify instructions that are dated, that are repeated, or that contradict each other. In latency work it applies under one condition: the prompt text itself is the lever, meaning the thing to change in order to shorten the wait. Findings are reported briefly: where the problem is, which pattern it matches, and what edit would address it.